**The browser names the wrong organization**

Marcus consults for a logistics firm and also uses another Claude organization in the same browser. While signing in from the Claude add-in in PowerPoint, he reaches a page with an "Authorize" button and a name that isn't the firm's.

The firm manages Claude for Microsoft 365 from the Enterprise Admin Console, and its settings apply only to members who sign in to its organization. Marcus should select "Authorize" only when the page shows "Authorizing for" with the firm's organization name. Since it shows something else, he selects "Switch organization", picks the firm, and then selects "Authorize".

If the switch isn't possible, he selects "Decline" and logs out of claude.ai in that browser. He then returns to the add-in, selects "Log in" again, and signs in with his work Claude account.